Claude still replies in a book club channel at a telecom equipment reseller, although the organization's default in Slack is now off. That channel, or its workspace, may store its own `true`.

Restricting Claude Tag to approved channels ends with an audit of all channels and workspaces. Using the Claude Tag API (beta, Claude Enterprise organizations only), set `enabled` to `null` on every workspace and every unapproved channel that stores `true`. A cleared setting is inherited again, so the off default applies. In Python, with the Enterprise Admin API key in `ANTHROPIC_API_KEY`:

```python
import anthropic

client = anthropic.Anthropic()

client.beta.organization.claude_tag.slack_workspaces.update(
    "slws_011CZkZnWa7xPc3uJfZe5LgT",
    settings={"enabled": None},
)
client.beta.organization.claude_tag.slack_channels.update(
    "slch_011CZkZmRt4vNq8sHbYw2KdX",
    settings={"enabled": None},
)
```

Leave `true` in place on approved channels. A channel that Claude is invited to later inherits the default, so Claude stays off there.